A data analyst named Olu knows that Claude Code can repeat work automatically, and he has seen several options with similar descriptions. His job needs to run at night after he has closed his laptop and gone home, so what matters to him is where each option runs.

Claude Code has three features that schedule work. Two of them, Desktop scheduled tasks and the `/loop` command, schedule work on his own machine. The third, cloud scheduled tasks (formerly routines, in research preview), runs in the cloud: on Anthropic-managed infrastructure, or on an organization's self-hosted environment when routed there. Because cloud scheduled tasks keep working when the laptop is closed, they fit Olu's night job. He creates one at claude.ai/code/routines or with `/schedule` in the CLI.